**What appears in AWS when Office calls Bedrock directly**

An insurer's cloud engineer must list every change to the AWS account before analysts get Claude in Excel. The analysts will sign in with their Microsoft work accounts, and no gateway will sit in between.

That design is the Bedrock direct path of Claude for M365, where the add-in authenticates via Microsoft Entra ID and calls Amazon Bedrock itself. Running `/claude-for-msft-365-install:setup`, the wizard of the `claude-for-msft-365-install` plugin, creates two things in AWS:

- an IAM OIDC identity provider that trusts Microsoft Entra ID tokens;
- a role with the `bedrock:InvokeModel` and `bedrock:InvokeModelWithResponseStream` permissions, with a trust policy scoped to the Claude add-in's application ID.

The wizard also generates the add-in manifest and handles Azure admin consent. By default, any tenant user who has the role ARN can assume the role; requiring assignment on the Entra enterprise application narrows that.